**How do I point Claude Desktop at our own LLM proxy if I'm writing the config by hand?**

For Claude Desktop on third-party (3P), set `inferenceProvider` to `gateway`. That makes a self-hosted LLM gateway, such as LiteLLM, Portkey or an in-house proxy, the app's inference provider. Put the gateway's full URL in `inferenceGatewayBaseUrl`, and supply a credential with the credential keys. With a static key generated in your gateway, the key goes in `inferenceGatewayApiKey`:

```json
{
  "inferenceProvider": "gateway",
  "inferenceGatewayBaseUrl": "https://gateway.example.com",
  "inferenceGatewayApiKey": "<key generated in your gateway>"
}
```

Single sign-on and a credential helper (`inferenceCredentialHelper`) are the other ways to authenticate. Whichever you choose, the gateway must implement the Anthropic Messages API, and `POST /v1/messages` with streaming and tool use is required.